`client.beta.sessions.create`, given an `initial_events` list, both creates a Claude Managed Agents (beta) session and starts its work. This Python example seeds the session with one `user.message` whose `content` holds a single `text` block:

```python
seeded_session = client.beta.sessions.create(
    agent=agent.id,
    environment_id=environment.id,
    initial_events=[
        {
            "type": "user.message",
            "content": [
                {"type": "text", "text": "List the files in the working directory."}
            ],
        },
    ],
)
```

The agent and environment are created beforehand. On Amazon Bedrock, most session samples need changes before use.